**Having the platform grade the work until it meets the bar**

A job that ends in one checkable thing, whether a report, a dataset or a pull request, can be graded and retried by the Claude Managed Agents harness itself. The developer writes the pass criteria as a rubric, and the grade-and-iterate loop continues until those criteria are met. To get that loop, kick the session off with `user.define_outcome` plus the rubric, which is the default for such jobs. Do not also send `user.message` as a kickoff; the two are mutually exclusive.